Saying that a project "uses Claude on AWS" doesn't yet identify a client in the Anthropic Python SDK, because Amazon Bedrock and Claude Platform on AWS are distinct integrations. On Bedrock, install with `pip install "anthropic[bedrock]"` and import either `AnthropicBedrockMantle` or `AnthropicBedrock`. On Claude Platform on AWS, install with `pip install "anthropic[aws]"` and provide a workspace ID, either in `ANTHROPIC_AWS_WORKSPACE_ID` or as the constructor's `workspace_id`. The class that accepts it is `AnthropicAWS`, which is in beta.

```python
from anthropic import AnthropicAWS  # Claude Platform on AWS (beta)
from anthropic import AnthropicBedrock, AnthropicBedrockMantle  # Amazon Bedrock
```